Conversations, along with their recordings and transcripts, account for four of the 14 tool names on a Claude marketplace listing for live deal, engagement and pipeline data. Recordings appear in `conversation_recording_by_id` and transcripts in `conversation_transcript_by_id`, while `conversation_by_id` and `search_conversations` complete the group. These four conversation tools are part of the Salesloft integration for Claude.